**Letting Claude Duet pay for an approved purchase**

A Pro or Max subscriber in the US who wants Claude Duet to pay for an item, and not only find it, needs to connect a digital wallet made by Stripe. That wallet is called Link. After the connection is made, Claude Duet (currently a research preview) can use it to pay, but only for purchases that the person has approved. The payment method behind the wallet must be a US one.